.NET 9 or later is the minimum for anyone building the C# edition of the sample program that runs a slow tool in the background through the Claude Messages API. Whatever the language, install the newest SDK release and make a credential available where the SDK can locate it; a CLI sign-in supplies one when you work on your own machine. With these in place, you are ready for Anthropic's async tool loop tutorial.